**Timeline: recovering a first link attempt without restarting it**

This reconstruction follows a team testing Linked billing (beta) on Claude Platform, where customers pay for a product's Claude usage through their own Claude organization. The team planned to bill only with its operator service account's credential and had never chosen a default workspace.

**Minute 0.** A test user approves the OAuth app. The back end now holds a one-time code, valid for 5 minutes, which it must exchange for a connection to the customer's organization.

**Minute 0, seconds later.** The exchange is refused with `unauthorized_client`.

**Minute 1.** An engineer finds the cause. The default workspace (`connection_token_workspace_id`) is the workspace of your organization where requests made with a customer's own access token run. Every new app must have one, including apps that never use such tokens.

**Minute 2.** An admin opens the app's **Client authentication** tab in the Claude Console. Because an operator service account was already saved, the setting **Default workspace for platform auth mode OAuth tokens** is visible. The admin clicks **Choose workspace**. The choice has to be unarchived and include the service account as a member, so the admin picks the built-in workspace named **Default**, which every service account belongs to, and clicks **Save**.

**Remaining minutes.** The refusal did not consume the code, so the back end can submit the same code again as long as its 5 minutes have not run out.

The window is tight, because a saved change can take a few minutes to reach `auth.claude.com`, Anthropic's authorization server. The team's follow-up was to finish all settings first and wait a few minutes after the final save before linking anyone.